Technical writer Noor is editing the interface text and setup guide for her company's Claude connector. The draft has a field called "Okta URL", an error that reads "Okta token rejected", and a guide that opens with steps inside Okta.

The text describes Enterprise Managed Auth, on Claude Team and Enterprise plans, and specifically identity provider-issued assertions: JWTs that the customer's identity provider issues and signs. They work with Okta today, but a connector that accepts them should be built for any identity provider, and that extends to wording. Provider names stay out of setting names and error messages, so Noor rewrites the field and the error in neutral terms such as "issuer". The setup documentation puts the general steps first and follows them with a short section for each provider, which is where her Okta steps move.